# Decision guide: Shop Pay or the Shopify connector?

Two Shopify-related connections are easy to confuse, and they do different jobs. Shop Pay is Shopify's wallet; linked to Claude Duet, it lets Claude Duet pay for purchases you approve. The Shopify connector lets Claude work in your Shopify store.

**You run a Shopify store and want help managing products and orders.** Choose the Shopify connector. Shop Pay isn't required for this work.

**You want something bought on your behalf.** Choose Shop Pay. The Shopify connector doesn't need to be set up first, since either connection can be used without the other.

**You want both.** Set up each one on its own, because the two are connected separately.

## Check that Shop Pay is open to you

Three conditions have to hold:

- You are working in Claude Duet, which is a research preview.
- Your plan is Pro or Max.
- You are in the US.

If you are working in Claude, Cowork or Claude Code, Shop Pay isn't available there for now.

## Look in the right place

Searching the connectors directory for Shop Pay turns up no listing. The wallet is built into Claude Duet, which is why you connect it from within Claude Duet and not from the directory.